**Switching a script from signed requests to a key**

A newsroom's headline-suggestion script called Claude Platform on AWS, the Anthropic-operated platform accessed through an AWS account, with SigV4-signed requests. Its developer changes it to use a Claude Platform on AWS API key and keeps the custom IAM policy written for SigV4. That policy is now one permission short.

A principal that authenticates with an API key also needs `aws-external-anthropic:CallWithBearerToken`. This is a route-less action at the authentication layer: it corresponds to no API route and does not bind to a workspace ARN. It therefore goes in an Allow statement on `"Resource": "*"`, such as the one holding `ListWorkspaces`:

```json
{
  "Effect": "Allow",
  "Action": [
    "aws-external-anthropic:ListWorkspaces",
    "aws-external-anthropic:CallWithBearerToken",
    "sts:TagGetWebIdentityToken"
  ],
  "Resource": "*"
}
```

The rest of the policy stays in place. API key callers still need `aws-external-anthropic:CreateInference` for real-time inference, along with `sts:GetWebIdentityToken`.